**A release digest that belongs to no image**

Not every digest published with a Claude Enterprise MCP tunnel release refers to an image. The value `sha256:0a37c8cdadc366611c92db24d0c13bb616484d036acf7454b1d275fe9d92aa17`, listed for the December 15, 2026 release, matched neither `tunnel-gateway` nor `tunnel-client`. It was the digest of the Helm chart used for Kubernetes deployments, which was named `tunnel` and had version `3.0.0`.